A unique study identification number stands in for a participant's identity in research data sent to a Data Coordinating Center, while contact details remain securely stored at each clinical site. The systems used for data entry and study management are password protected and secured. When the study ends, its databases are de-identified and archived, and records are kept securely for the period set by the reviewing Institutional Review Board, institutional policies or sponsor requirements. This arrangement is customizable example text in Section 10.1.3 of FDA-Clinical-Protocol-Template.md, part of the clinical-trial-protocol skill in anthropics/healthcare.